Before writing any code, a developer at an energy utility sketches the call order for a command-line tool with three commands: dump all claude.ai chats, dump one person's chats, and open a known project. The sketch begins every command with a user lookup, which is more than the tool needs.

In the Compliance API for Claude Enterprise, listing chats across the organization has no prerequisite. The first command calls `GET /v1/compliance/apps/chats` immediately, using a Compliance Access Key with `read:compliance_user_data`.

Only the second command needs the lookup. Filtering by person uses `user_ids[]` values such as `user_01WxYzAbCdEfGhJkMnPqRsTu`, and those IDs come from List organization users.

The third command skips it as well, because the remaining chat, file and project endpoints take resource IDs directly.